**Q: I'm new to Projects in Claude Code and keep seeing the word "thread". Is that just a reply chain inside the chat, like in a messaging app?**

It's more than a reply chain. In a Claude Code project, a feature in public beta, threads are the workers. Every thread is its own session with its own context window, separate from the project conversation where Claude coordinates things. A thread handles one piece of work, and when it finishes, it reports back to that conversation. A cloud thread, meaning one that runs as a cloud session, does its work on a branch of its own. It opens a pull request when the task calls for one, so not every thread ends in a pull request.